Mei's team at an electronics retailer has an inventory service with its own error types, and she wants tool failures and results phrased in the company's terms without editing the shared packages.

The repository anthropics/commerce-agents provides an argument for this, `executor_class=`. Every tool call runs through the role's executor, `ShoppingToolExecutor` or `MerchantToolExecutor`, and `executor_class=` takes a subclass of it, so a deployment can supply its own `domain_error` mapping or result wording. The argument is accepted by `ShoppingAgent` and `MerchantAgent`, by the SDK toolsets, and by the MCP servers' `build_server`. Mei writes one subclass of `ShoppingToolExecutor` with her mapping and wording, then passes it as `executor_class=` on each path she runs: to `ShoppingAgent`, to the SDK toolset, and to `build_server` for the MCP server.